# Reference: environment variables specific to mcpdo

`mcpdo`, the experimental connection client bundled in `@modelcontextprotocol/inspector`, honors the catalog, storage and secret-store environment variables that the other MCP Inspector clients use. It adds three of its own. Two concern `mcpdod`, the background daemon that holds open MCP connections, and one concerns how a command selects a connection.

**`MCP_INSPECTOR_DAEMON_DIR`** names the directory for the daemon's socket, lock, token and log. When it is not set, the location falls back to `MCP_STORAGE_DIR` if that variable has a value, and otherwise to `~/.mcp-inspector`.

**`MCP_INSPECTOR_DAEMON_TOKEN`** is the IPC token used to address the daemon or to start it. It is optional: with the variable unset, the `mcpdo` command that starts the daemon creates a token, which the daemon then publishes to `mcpdod.token`.

**`MCP_ALLOW_DEFAULT_CONNECTION`**, set to `1`, lets a command that carries neither `@name` nor `--connection` use the most recently used connection, even when stdin is not a TTY.

```bash
MCP_ALLOW_DEFAULT_CONNECTION=1 mcpdo tools/list --format json
```

The two daemon variables are also set by `mcpdo private`. By default every shell talks to the same daemon and can use connections opened elsewhere. Evaluating the command's output gives the current shell a separate daemon with separate connections:

```bash
eval "$(mcpdo private)"
```

That separation organizes connections and does nothing to shield them from other processes running as the same user, so it should not be treated as a security boundary.